A platform engineer at a parcel-locker company keeps a spreadsheet of every secret string that her services hold, and she sighs at adding another row for a new Claude-based support-reply drafter. She assumes the row is unavoidable.

That assumption deserves a check first. A Developer API key, the secret created in the Claude Console that lets code call Claude, is one authentication method on Claude Platform among others, and some methods don't involve a key. She might not need to create one. The practical order is to compare the authentication methods before opening `platform.claude.com/keys/api-keys`. If a method without a key suits the drafter, the spreadsheet stays as it is. If a key is the right fit, she creates it with **Create key** and sets it in `ANTHROPIC_API_KEY`.